**`first_id` and `last_id` in a List Users response (Claude API)**

`first_id` and `last_id` are fields in the response of List Users, the Claude API endpoint `GET /v1/organizations/users` for an organization's members. `first_id` holds the first ID in the `data` list and can be sent as `before_id` to fetch the previous page. `last_id` holds the last ID in that list and can be sent as `after_id` to fetch the next page. Either field can be null. Here the shell variable `LAST_ID` stores the `last_id` of an earlier response:

```bash
curl "https://api.anthropic.com/v1/organizations/users?after_id=$LAST_ID" \
    -H 'anthropic-version: 2026-10-21' \
    -H "Authorization: Bearer $ANTHROPIC_API_KEY"
```